The word "compatibility" alone does not identify a single class for a support ticket. A third-party compatibility inquiry belongs to integration and API, a product compatibility question belongs to product information, and a compatibility issue belongs to technical issue. This three-way spread is part of the example user intent categories that Anthropic gives for routing tickets with Claude.